Giving a self-hosted Claude Managed Agents server an encryption key leaves it unable to use secrets that are still unencrypted, so they must be encrypted. When rolling back on Docker Compose, go to the new Compose directory and bring the server up with `docker compose up --build -d cma-server`. Inside the container, an x86_64 machine uses `/opt/cma-server/bin/linux_amd64/cma-server` and an aarch64 machine uses `/opt/cma-server/bin/linux_arm64/cma-server`. The command that does the encryption is `reseal`, which this script runs with the matching binary:

```bash
docker compose exec cma-server sh -ec '
  case "$(uname -m)" in x86_64) plat=linux_amd64 ;; aarch64) plat=linux_arm64 ;; esac
  exec "/opt/cma-server/bin/$plat/cma-server" reseal -config /etc/cma-server/config.yaml'
```